A construction company groups its cloud Claude conversations by project in a weekly usage report, yet every conversation lands in the "no project" bucket. The report reads session details from the same call that fetches each transcript.

That call is the cause. The Compliance API's remote session messages endpoint, available to Claude Enterprise organizations, embeds a `session` envelope beside the messages, and three values in it are always `null` there: `claude_project_id`, `started_by_user`, and `user.email_address`. A `null` in the envelope therefore says nothing about whether the session belongs to a project.

The real values come from the remote session list endpoint, `/v1/compliance/apps/sessions/remote`. The report should read them from the list entry and match it to the transcript by the session's `id`. One field needs no second lookup: `scheduled_task_id` has the same value in the envelope as on the list endpoint.